**Q: I thought a `resources/read` call in MCP only needed the URI. What does a complete request look like in version 2026-07-28?**

The URI is there, but in Model Context Protocol (MCP) version 2026-07-28 every request also carries the protocol version and client capabilities in `_meta`. An AI application reads a resource with a JSON-RPC message like this:

```json
{
  "jsonrpc": "2.0",
  "id": 2,
  "method": "resources/read",
  "params": {
    "uri": "calendar://events/2027-06",
    "_meta": {
      "io.modelcontextprotocol/protocolVersion": "2026-07-28",
      "io.modelcontextprotocol/clientInfo": {
        "name": "example-client",
        "version": "1.0.0"
      },
      "io.modelcontextprotocol/clientCapabilities": {
        "elicitation": {}
      }
    }
  }
}
```

`_meta` sits inside `params`. It holds the protocol version string, the client's name and version under `io.modelcontextprotocol/clientInfo`, and the client's capabilities under `io.modelcontextprotocol/clientCapabilities`.